**Q: I've been a corporate secretary for years, and my worry with drafting tools is that they stop at the statute. Does `/written-consent` look at our own governing documents?**

It is written to. When confirming the consent rules for the state of incorporation, the corporate-legal `/written-consent` skill in Anthropic's claude-for-legal repository has Claude check whether the company's charter or bylaws override any default state-law rule on written consents. The skill gives three examples of such overrides: a higher signature threshold, a different notice window, or a restriction on which actions can be taken by consent at all. Claude is also told to cite any charter or bylaw provisions that it relies on.